**Unfamiliar add-on names cluttering a usage report**

Fatima builds the monthly Claude Code report for her engineering director. The breakdown keeps filling with names of outside add-ons that individual developers installed, which makes the chart hard to read. She never switched on detailed tool logging, so the names surprise her.

In Claude Code's OpenTelemetry export, leaving `OTEL_LOG_TOOL_DETAILS` unset is not the same as setting it to `0`. While it is unset, third-party plugin and skill names can appear in the `plugin.name` and `skill.name` attributes. An explicit `0` hides them:

```bash
export CLAUDE_CODE_ENABLE_TELEMETRY=1
export OTEL_LOG_TOOL_DETAILS=0
```

The value `1` goes the other way and enables logging of tool parameters such as Bash commands and tool input. Even at `0`, some span attributes, such as `tool_name`, still carry MCP server and tool names.